Fixed `high` effort and two re-run policies were compared for Claude Opus 5.5 on a SWE-bench Pro subset. With everything at `high`, 95.3% of tasks were solved for $0.29 USD per task. Starting at `low`, where 13% failed, and re-running failures at `high` solved about 97% for about $0.17 USD; starting at `medium` solved about 97% for about $0.24 USD. Those costs include the failed cheap attempts. The benefit is the saving, since most of the small lift is the second attempt: re-running a `high` run's failures at `high` scores about the same for more money.